**Q: Just set up the Miro plugin in Claude Code and connected my workspace. What should I type first?**

The marketplace listing for the Miro plugin, which connects Claude Code to Miro boards, suggests four example prompts to try:

- "Summarize the board [board URL]"
- "Create a flowchart for the login flow"
- "Extract specs from the board"
- "Review PR 123 on the board"

In the first prompt, `[board URL]` stands for the link to your own Miro board, and in the last, PR means pull request. All four are written in natural language rather than as slash commands. With your Miro workspace connected, you share a board URL and describe the need, and the plugin loads the right skill automatically.